# Pre-flight checklist for the `config/` directory of an MCP tunnel

Use this list on a Claude Enterprise MCP tunnel on Docker Compose after writing the configs and before setting up certificates. Work from the deployment directory.

**Both files exist.** The proxy reads `config/mcp-proxy.yaml`, and the tunnel client reads `config/tunnel-client.yaml`.

**The mode is set.** Run this after creating them:

```bash
chmod 644 config/*.yaml
```

**At least one route is defined.** A route connects a name to a server's internal URL, and the stack requires one or more. The sample names `docs` and `search` are placeholders for your own.

**The two lists agree.** Compare these fragments:

```yaml
# config/mcp-proxy.yaml
routes:
  wiki: http://wiki-mcp.example.corp:8080
  build-logs: http://10.0.12.9:9000
```

```yaml
# config/tunnel-client.yaml
servers:
  - name: wiki
```

This pair fails the check. `build-logs` has a URL under `routes` but no entry under `servers`, and every route is listed in both places. Adding `- name: build-logs` to the client file fixes it.

**The names are legal.** `build-logs` is acceptable, while `Build_Logs` is not. Capital letters and underscores fall outside the allowed set of lowercase letters, digits, and hyphens.

**Every proxy key is spelled correctly.** The reference proxy config includes this line:

```yaml
local_tunnel_client: true
```

It makes the proxy refuse any key in `config/mcp-proxy.yaml` that it doesn't recognize. Check the spelling of keys such as `listen_addr`, `log_level`, `shutdown_timeout`, `tls`, `routes`, and `upstream`.